`claude-fable-5-2` through `claude-opus-4-5-20251101`: the model list for PDF support on Claude Platform has 20 entries, and every active Claude model can process PDFs. By family, the IDs are:

* Fable: `claude-fable-5-2`, `claude-fable-5-1`, `claude-fable-5`
* Mythos: `claude-mythos-5-2`, `claude-mythos-5-1`, `claude-mythos-5`, `claude-mythos-preview`
* Opus: `claude-opus-5-6`, `claude-opus-5-5`, `claude-opus-5`, `claude-opus-4-8`, `claude-opus-4-7`, `claude-opus-4-6`, `claude-opus-4-5-20251101`
* Sonnet: `claude-sonnet-5-6`, `claude-sonnet-5-5`, `claude-sonnet-5`, `claude-sonnet-4-6`
* Haiku: `claude-haiku-5-5`, `claude-haiku-4-5-20251001`